**Q: I need every model request from Claude Desktop on 3P to carry a tenant header for our gateway. I figured I'd put our auth token in the same place. Fine?**

The tenant header is fine, but the token is not. Claude Desktop on 3P, the app's third-party mode, has the key `inferenceCustomHeaders` ("Custom inference headers" in the app, since version 1.8089.0). It takes an object that maps header names to values, and those headers go out with every model request. It is meant only for routing and tenant headers. Because the key is stored and distributed as plain configuration, credentials must never go in it. Supply the token through the credential helper script named in `inferenceCredentialHelper` instead, which can print JSON with a `headers` field.